The Blender connector lets Claude clean up naming in an open Blender scene. Claude can rename data blocks, such as objects, collections and materials, so that each name matches what it contains. It can also flag misleading names, for example a collection called "rocks" that only holds pebble meshes. The connector needs Claude Desktop and Blender running on the same machine.